**`content` of a browser use `tool_result`**

The `content` field of a `tool_result` for the Claude API's browser use tool (`browser_toolset_20260801`) accepts either a string or a list of content blocks. Member tools (the individual browser actions) such as `navigate`, `read_page`, `left_click`, and `type` answer with text. The `screenshot` member answers with an image block of the viewport. In this Python handler, `png_base64` is the base64 PNG data that your browser automation captured:

```python
def screenshot_content(png_base64):
    return [
        {
            "type": "image",
            "source": {
                "type": "base64",
                "media_type": "image/png",
                "data": png_base64,
            },
        }
    ]
```